**`us_only_inference_enabled` and `location_metadata_enabled`**

`us_only_inference_enabled` ("US-only inference") reports whether inference runs only in the United States. The Claude Compliance API includes it for Claude Enterprise organizations in the response of `GET /v1/compliance/organizations/{organization_id}/settings`, where it states whether the arrangement is in place at the organization level. The same response can carry `location_metadata_enabled` ("Location metadata"), a Boolean that reports whether Claude can use members' approximate location, meaning their city or region.